To draw out how a planned Claude skill will be used, an author can ask the user four things: which functions it should cover, some examples of its use, whether there are uses beyond a few imagined requests, and what wording from a user should trigger it. Offering guesses like "Rotate this image" and "Remove the red-eye from this image" is part of the third question. This set appears in Step 1 of the plugin-dev plugin's skill-creator guide, written for a hypothetical image-editor skill.